SDK Architecture Pattern (`concepts/sdk-architecture-pattern.md`) is the document that the video-sdk/web skill of the partner-built Zoom plugin for Claude recommends reading first. The skill calls it "your key to unlocking the entire SDK", meaning the Zoom Video SDK for Web, and labels it the master document. It is also where the skill sends the quick-reference question "How do I implement [feature]?".